Turning a sector or theme into a finished research note is the job of one agent template in Anthropic's anthropics/financial-services repository on GitHub. The work begins with an industry overview, moves to the competitive landscape, then to peer comps, then to a shortlist of ideas, and ends with the note itself. The template that runs this pipeline is `market-researcher`, found under `managed-agent-cookbooks/market-researcher`.